At a publishing house, editors want Claude to use Google Drive without interruption, while the operations manager wants Claude to check with people before it uses Slack. So far the manager has relied on a memo asking staff to be careful.

Connector settings in custom roles on the Claude Enterprise plan replace the memo. Connectors are the integrations an organization has added, such as Slack or Google Drive. When configuring a role in Organization settings > Roles, the Connectors tab offers three levels: Always allow, Always ask (previously called Needs approval), and Blocked. One level can apply to all connectors, or the setting can be customized per connector or per connector tool.

The manager edits the editors' role, sets Google Drive to Always allow and Slack to Always ask, and clicks "Save role." A single tool within a connector could be set to Blocked in the same way.